"Scaling AI Agent Development at Netflix: Production Insights with Claude Sonnet 4.5" is a technical webinar available on demand on claude.com. Netflix engineering leaders present it together with Anthropic's Applied AI team. Its subject is how Netflix scales AI-powered productivity across more than 3,000 developers. The featured speakers from Netflix are Eric Wendelin (Engineering Leader), Adam Berry (Staff Engineer) and Zee Waheed (AI Platform Team). Anthropic is represented by Matt Bleifer (Product Manager) and Gagan Bhat (Applied AI).